**Q: Our leadership team is tempted to hold off on frontier models until things settle. What would KPMG's Todd Lohr say to that?**

He advised against waiting. In an interview Anthropic published on November 23, 2026, Lohr, KPMG US Vice Chair and Head of Client Technology & Innovation, said "wait and see" is not likely a sustainable answer for most organizations, because he couldn't think of a business or industry that would avoid some level of disruption from AI. His recommendation was to "adopt and secure at the same time." That means thinking through safety and security, defining the guardrails, and putting them in place so you can move faster through the enterprise. He added that deployment has to be aligned to business strategy and goals and done in a safe and secure manner.